A QA engineer asks Claude to find out why a checkout page in an online furniture store shows a blank cart. The script error fires during the first load, yet the agent's look at console messages turns up nothing. The engineer had opened the page by hand and connected the automation afterward.

Timing explains the gap. In the browser use tool (`browser_toolset_20260801`), the application runs every call against its own browser automation, and nothing executes on Anthropic's side. The `read_console` and `read_network` member tools, which return console and network entries, therefore have two limits. They can surface only what that automation is able to capture, and their record begins at the moment the automation attached to the tab. Earlier messages and requests aren't reported. The fix is to attach first and load the checkout page afterward, and to confirm that the automation captures the kind of entry being investigated.